**Q: Quick list, please: what multi-agent coordination patterns does Anthropic describe, and what's each for?**

Anthropic's April 2026 article "Multi-agent coordination patterns: Five approaches and when to use them" covers five, each matched to a kind of problem:

- **Generator-verifier** is for quality-critical output with explicit evaluation criteria.
- **Orchestrator-subagent** is for clear task decomposition with bounded subtasks.
- **Agent teams** is for parallel, independent, long-running subtasks.
- **Message bus** is for event-driven pipelines with a growing agent ecosystem.
- **Shared-state** is for collaborative work where agents build on each other's findings.

Anthropic recommends starting with the simplest of these that could work, observing where it struggles, and evolving from there.